When a piece needs a punchier opening, a different voiceover or a new look, a user of Runway Creative can make the change by requesting it. Runway's listing on the Claude Marketplace calls this capability "Edit by asking." The request goes to, and the revision comes from, the platform's Claude-powered agent, Runway Agent.